The `content` list of a user message in `client.messages.create(...)` can hold a text question next to an image that is already stored in the Claude Files API. The image block contains no picture data. Its `source` has the type `"file"` and names the upload by `file_id`. In this Python SDK example, `image_file` is the result of an earlier `client.files.upload` call.

```python
response = client.messages.create(
    model="claude-opus-5-6",
    max_tokens=16000,
    messages=[{
        "role": "user",
        "content": [
            {"type": "text", "text": "What's in this image?"},
            {
                "type": "image",
                "source": {"type": "file", "file_id": image_file.id}
            }
        ]
    }],
)
```